# Timeline: what changes at each stage of adopting EFS

Enterprise Frontier Safeguards (EFS) is a beta offering that provides Zero Data Retention (ZDR) to eligible organizations using Claude's most capable models. This timeline follows an organization whose workspace is on Legacy ZDR and whose developers want a model that requires data retention.

**Stage 1: before EFS.** Calls from the Legacy ZDR workspace to that model fail, with one exception: Anthropic may have authorized the organization to use the model under Legacy ZDR. Lacking that authorization, the developers can send the calls from an EFS workspace, or from a workspace on Anthropic-managed storage, where Anthropic stores encrypted copies of prompts and responses. This organization chooses EFS.

**Stage 2: application.** Someone opens the Programs page in the Claude Console at https://platform.claude.com/settings/programs. If **Enterprise Frontier Safeguards** is missing from the page, the organization submits an application.

**Stage 3: terms.** Anthropic confirms eligibility, after which an Organization Admin returns to the Programs page and accepts the terms.

**Stage 4: workspace setup.** On Claude Platform, EFS is turned on for one workspace at a time. An organization that has Legacy ZDR on Claude Models on Google Cloud (Anthropic managed) or on Claude Platform on AWS builds a new workspace and selects **Enterprise Frontier Safeguards** in the course of creating it.

**Stage 5: the configuration takes effect.** Coverage starts at this moment and runs forward only. Requests from the earlier stages aren't covered, and data written during them remains in its original location until it expires.